A lower `effort` value changes how Claude works with tools. Effort is the parameter that sets how many tokens Claude spends, sent as `output_config.effort` in the Messages API on models that support it, such as Claude Opus 4.7 and Claude Sonnet 5.5. It covers both the tool calls and the text around them. At lower levels Claude tends to make fewer calls, merge several operations into one call, act without a preamble and confirm completion tersely. These are tendencies, so individual runs can differ.